**Is there any record of changes to our Claude organization's IP allowlist? I want to review edits after the fact.**

There is, provided your organization has set up the Compliance API. Its Activity Feed logs changes made to the IP allowlist, the beta setting that restricts covered requests to approved IP ranges, and you can audit them there.

This is useful if you let admins (owners in claude.ai) reach the allowlist settings page from any IP address. That option means an attacker with a compromised admin or owner session could alter the list remotely, and the Activity Feed gives you a record to check.